Lunch is in five minutes, and a print shop's developer figures he can generate a new connection credential now and apply it afterward. The shop's job-queue server uses an MCP tunnel on Claude Platform (research preview), installed by Helm without programmatic access, and splitting the work is risky.

Clicking **Rotate token** on the tunnel detail page in the Claude Console invalidates the current tunnel token immediately. Until the Secret is updated and the rollout completes, a pod that restarts with the old token (eviction, node drain, OOM) cannot reconnect. The remaining two steps should follow the click promptly:

```bash
kubectl -n mcp-tunnel create secret generic mcp-tunnel-token \
  --from-literal=tunnel-token='eyJ...' --dry-run=client -o yaml | kubectl apply -f -
kubectl -n mcp-tunnel rollout restart deploy/mcp-tunnel
```

For stricter availability requirements, programmatic access (Workload Identity Federation) lets the chart rotate the token atomically.